A DevOps contractor is choosing how to block a tool on a client's machines and asks what happens if Claude Code's built-in guard is itself too slow on some turn.

The guard is the sec-default mod, which protects an organization's tool policy from plugins a person installs. Its `tool.list` hook helps decide the session's tool pool. If that hook runs out of time, the engine answers without it for that turn and asks again at the next turn.

A deny rule in managed settings does not depend on that hook finishing. It holds either way, because the engine applies it. For the contractor, a managed deny rule stays in force even on a turn when sec-default's listing hook timed out.